**Limiting a cost report to certain product surfaces**

By default, `GET /v1/organizations/analytics/cost` in the Claude API counts cost from every product. Fourteen values can narrow it. Three end in `_api`: `messages_api`, `message_batches_api` and `managed_agents_api`. Six begin with `claude_`: `claude_code`, `claude_console`, `claude_design`, `claude_in_chrome`, `claude_meetings` and `claude_tag`. The rest are `chat`, `chat_cowork_unified`, `cowork`, `office_agent` and `science`. They go in the `products[]` query parameter. Get Cost By Dimension is in beta, and requests from organizations with HIPAA readiness enabled return a 400 error.

```http
GET /v1/organizations/analytics/cost?starting_at=2026-09-01T00:00:00Z&products[]=messages_api&products[]=message_batches_api
anthropic-beta: analytics-usage-cost-2026-08-24
```